`ok` and `truncated` are the two values that `status` can take on a row of `results.jsonl`, the per-case results file in a `/claude-api build-eval` eval of a Claude app. A row is `truncated` when the response reached `max_tokens`. The eval report reacts to that value in two ways: it keeps a count of such rows, and it omits them when computing means. An answer that was cut short is therefore never scored as a wrong one.

```json
{"status": "truncated"}
```